**Could someone show me a curl command that makes a plugin mandatory in our Claude Enterprise organization?**

Call Set Plugin Installation Setting in the Plugins API with `installation_preference` set to `required`:

```bash
curl https://api.anthropic.com/v1/organizations/plugins/$PLUGIN_ID/installation_settings/$TARGET \
    -H 'Content-Type: application/json' \
    -H 'anthropic-version: 2026-10-21' \
    -H "Authorization: Bearer $ANTHROPIC_API_KEY" \
    -d '{"installation_preference": "required"}'
```

`$PLUGIN_ID` is the `plugin_` ID of an organization-owned Plugin. `$TARGET` is `organization` for the organization-wide setting or an `rbac_group_` ID for one RBAC Group, and `$ANTHROPIC_API_KEY` holds an Admin API key with the `write:plugins` scope. Choosing `organization` also stops the Plugin from inheriting its marketplace's default.